Pull requests merged per developer rose 79% while total incidents fell 5%. Those are the results one company reported once Claude Code had become the standard throughout its engineering organization. The company is Salesforce, and Anthropic's November 23, 2026 article "The enterprise guide to securing coding agents" relays both numbers near its opening, before turning to the risks that leaders must mitigate as agents do more.